**Q: I'm porting queries to the Snowflake SQL API v2. I assume I can keep my `:1`-style placeholders and just fill in `bindings`?**

No, those have to change. The Snowflake SQL API v2 reference in the snowflake-api skill of Anthropic's claude-tag-plugins repository says that named and `:1`-style numeric placeholders are not supported. Use positional `?` placeholders instead. The `bindings` field is a 1-indexed object with string keys: `"1"` maps to the first `?` in the SQL, `"2"` to the second, and so on in order. Every value is a string, and `type` tells Snowflake how to coerce it.

```json
{
  "statement": "SELECT * FROM my_table WHERE COL_A = ?",
  "bindings": { "1": {"type": "TEXT", "value": "abc"} }
}
```

One more limit applies: bindings are not supported in multi-statement requests.